**Annotated snippet: turning a cited Claude response into text with footnotes**

An answer from `claude-opus-5-6` that cites `search_result` blocks (your own retrieved text, sent through the Claude Messages API with citations enabled) arrives in pieces. The Python function below takes the assistant message as parsed JSON and reassembles it.

```python
def render(message):
    parts, notes = [], []
    for block in message["content"]:
        if block["type"] != "text":
            continue
        parts.append(block["text"])
        for c in block.get("citations") or []:
            label = c["title"] or c["source"]
            notes.append((label, c["cited_text"]))
            parts.append(f"[{len(notes)}]")
    return "".join(parts), notes
```

The loop exists because the reply is split over several `text` blocks, and reading only the first would drop the rest of the answer.

`block.get("citations") or []` handles the connecting blocks. A block that draws on a search result has a `citations` array, while a bridging phrase such as "To set this up from scratch, you'll need to " can come with no `citations` key.

`c["title"] or c["source"]` covers a null title by falling back to the source string.

`c["cited_text"]` supplies the footnote body. It is the complete text of every cited block, concatenated, matching the slice `content[start_block_index:end_block_index]` of the original search result. Because `claude-opus-5-6` cites whole blocks and never a substring inside one, the footnote can include sentences that the answer did not use. The renderer cannot learn a narrower span from the citation. If footnotes come out too long, change the request by breaking the search result's `content` array into smaller text blocks.